**Withdrawing a tool doesn't cut off its late results**

An async call to a custom tool can go on receiving late results (results delivered after the call was made and first answered) even when its tool has been withdrawn from a Claude Messages API conversation. A custom tool introduced partway through a conversation is also eligible for async calls. Both behaviors come with mid-conversation tool changes, which are in beta: withdrawal uses a `tool_removal` block, and definition uses a `tool_addition` block.